Once a cost review of a Claude API project ends, one measure is explicitly meant to remain enabled for good. It reduces the bill with no effect on the quality of the output, so it is introduced among the earliest levers, ahead of anything that exchanges intelligence for savings, such as a change of model or effort. That measure is prompt caching, one of the five quality-preserving levers known as free wins, and it is treated as permanent.